**Deprecated `id` field in the Delete Code Artifact response**

`id` is a deprecated string field in the response of Delete Code Artifact, the Claude Compliance API endpoint `DELETE /v1/compliance/apps/code/artifacts/{artifact_id}`. It always has the same value as `code_artifact_id`, the ID of the Code Artifact that was deleted. Code that reads the response should use `code_artifact_id` instead of `id`.

```json
{
  "code_artifact_id": "cart_xyz789",
  "id": "cart_xyz789",
  "type": "code_artifact_deleted"
}
```